`created_at` and `created_by` describe a project's origin in the response of `GET /v1/organizations/analytics/projects`, the Claude API's beta Get Project Usage endpoint (Claude Enterprise, `read:analytics` scope). `created_at` is an RFC 3339 timestamp, null if no creation was recorded. `created_by` holds `type` (always `user_actor`), `email_address` and `user_id`, and is null if no creation was recorded or the creator's account no longer exists.

```json
"created_at": "2019-12-27T18:11:19.117Z",
"created_by": {
  "email_address": "email_address",
  "type": "user_actor",
  "user_id": "user_id"
}
```